A business school student is assembling examples of companies that host huge amounts of material uploaded by the public and have brought in AI to manage it. She needs one profile with the basics: what the company does, where it is, and how big its library is.

Scribd, Inc. fits. Anthropic's customer case study describes it as a multinational technology company focused on the written and spoken word. Its user-generated content sits on two of its products, Scribd and Slideshare, and together they hold hundreds of millions of documents and more. For her summary table, the case study lists the industry as Entertainment, the company size as Medium, the location as North America and the product used as the Claude Platform. Scribd, Inc. uses Claude to write metadata, such as descriptions, for those uploads.